# Worked Example: Probing Capabilities in a Zoom App

Suppose a Zoom App needs the `authorize` API, and the API appears to be unavailable. The Zoom Apps SDK 5-Minute Preflight Runbook (in the partner-built Zoom plugin of anthropics/knowledge-work-plugins) has a fast decision tree with three branches. A blank panel leads to the domain allowlist, HTTPS or CSP headers. An OAuth loop or failure leads to a redirect, state or scope mismatch. An unavailable API, the case here, leads to the wrong running context or a capability that was not granted.

The runbook's rule is to call APIs only when the current context and capability set support them, and to inspect the results of initialization and capability negotiation. Its probe, placed early in app startup to avoid calling unavailable APIs, does that inspection:

```javascript
import zoomSdk from '@zoom/appssdk';

async function probeSdk() {
  const config = await zoomSdk.config({
    capabilities: [
      'getSupportedJsApis',
      'getRunningContext',
      'authorize',
      'openUrl',
      'shareApp',
    ],
  });

  console.log('runningContext:', config.runningContext);
  console.log('supportedApis:', config.supportedApis || []);

  const supported = new Set(config.supportedApis || []);
  if (!supported.has('authorize')) {
    console.warn('authorize API unavailable in this context/capability set');
  }
}
```

The first log line shows the running context. If the app was expected to run `inMeeting` and the log shows `inMainClient`, the developer has found a context mismatch, which the runbook says often looks like missing APIs. Other contexts include `inWebinar`. The second line lists the supported APIs, and the warning fires when `authorize` is absent from that list. It is also worth confirming the runbook's very first check: the app type in Zoom Marketplace must be Zoom App.